# Design Note: A Reference Checker Built on Claude and PubMed

**Goal.** The tool takes references from a manuscript's bibliography and finds their PubMed entries.

**Approach.** Claude's PubMed integration can match a citation to its PubMed ID (PMID) and can convert among PMID, PMC ID and DOI. We reach it with the Anthropic Python SDK through the Messages API's MCP connector, which requires a beta flag, using the model `claude-sonnet-5-5`.

```python
import anthropic

client = anthropic.Anthropic()

response = client.beta.messages.create(
    model="claude-sonnet-5-5",
    max_tokens=4096,
    messages=[{"role": "user", "content": "Look up this citation: Smith J, Nature 2020, vol 52, page 811"}],
    mcp_servers=[{"type": "url", "url": "https://pubmed.mcp.claude.com/mcp", "name": "pubmed"}],
    tools=[{"type": "mcp_toolset", "mcp_server_name": "pubmed"}],
    betas=["mcp-client-2025-11-20"]
)
```

The `mcp_servers` entry gives the server's URL and the name `pubmed`. The `mcp_toolset` entry in `tools` refers to that name, and `betas` carries `mcp-client-2025-11-20`.

**Data origin and freshness.** Results come from official NCBI sources: PubMed (the National Library of Medicine's MEDLINE database), PubMed Central and the NCBI E-utilities API. PubMed is updated daily, and the integration offers real-time access to the latest available NCBI data. Even so, the data may not reflect the most current or accurate information available from the National Library of Medicine, so the tool will display that caveat beside its results.

**Scope of data.** Only publicly available research articles are reachable through the integration, and no patient data or personal health information is accessible. The search queries are used solely to retrieve relevant articles.